Marta runs a small online shop for handmade ceramics, and her repeat buyers keep recommending it to friends. She wants to reward them for it, and she would also like to pay a few bloggers when their readers buy something. She already works in Claude most days and wonders whether she can set this up from there.

The Claude marketplace lists a plugin called GrowSurf for this purpose. Its description reads: "Build and manage GrowSurf referral and affiliate programs with Claude." A referral program covers the customers who recommend her shop, and an affiliate program covers partners like the bloggers. Both run on GrowSurf, and the plugin lets Marta create and manage them through Claude. She adds it with the "Add to Claude" link on the GrowSurf marketplace page.